A developer building a recipe-planning service in Rust has added the `anthropic` crate and can already send messages to Claude. She now wants a mock client for her tests, which the plain install did not provide, and she wonders whether it lives in a separate crate.

It lives in the same one. The Anthropic Rust SDK, which is in beta, keeps optional functionality behind Cargo features, the named switches that turn on parts of a crate. The command to enable one has this form:

```bash
cargo add anthropic --features <feature>
```

Her mock client comes from the `test-util` feature, so she runs:

```bash
cargo add anthropic --features test-util
```

The same command shape covers the other options. Replacing the name with `admin` adds the Admin API, `schemars` adds JSON schemas derived from Rust types, and `vertex` adds one of the cloud platform clients.